**Leave rules versus leave records: two skills in UKG Anywhere for Claude**

UKG Anywhere for Claude, a Claude marketplace plugin, uses the UKG MCP server to make a company's HR and workforce data available inside Claude. Two of its skills touch on leave, and they approach it from different sides.

*Search Documents* (search-documents-skill) deals with what the company has written down. It answers questions about the user's own company policies, procedures and workplace guidance in UKG, and its answers come from the company's policies and published documents. Leave and PTO (paid time off) rules are one topic among several. Others include benefits, holidays, expenses, travel, onboarding and IT how-to.

*Time Off & Accruals* (time-off-skill) deals with requests and balances. It submits PTO, vacation or sick requests in UKG, checks balances and the status of a request, and reviews accrual history, which is the record of how leave was earned or used.

| | search-documents-skill | time-off-skill |
|---|---|---|
| Subject | Policies, procedures, workplace guidance | Time-off requests, balances, accrual history |
| Connection to leave | Leave and PTO rules | PTO, vacation and sick requests |
| Other topics | Benefits, holidays, expenses, travel, onboarding, IT how-to | Request status; how leave was earned or used |

A question such as "What does our policy say about PTO?" concerns a written rule and matches search-documents-skill. "How much vacation do I have left?" concerns a balance, and "Submit a sick request for today" is a request to take leave. Both of those match time-off-skill.